The claude-md-improver skill in the CLAUDE.md Management plugin (anthropics/claude-plugins-official) includes a note about how CLAUDE.md files, which supply project context, are located. It states: "Claude auto-discovers CLAUDE.md files in parent directories, making monorepo setups work automatically." The note accompanies the skill's table of file types, which includes package-specific files at `./packages/*/CLAUDE.md` for module-level context in monorepos.